**Questions and answers: who sets the NDA standards in nda-review?**

*What decides whether an NDA is GREEN, YELLOW or RED?*
In the nda-review skill of Anthropic's commercial-legal plugin (claude-for-legal repository), the team's own playbook decides. Claude is told to read it before triaging anything. The file is `~/.claude/plugins/config/claude-for-legal/commercial-legal/CLAUDE.md`, and the route inside it runs from `## Playbook` to the matching side (sales or purchasing) to `NDA triage positions`. That section is the source of truth for the particular team on the particular side.

*Does the skill supply fallback positions?*
It does not. The skill's stated view is that hardcoded defaults would be unsafe, given how much the law, the market and each team's tolerance for risk vary.

*What happens when the playbook is silent?*
Two cases trigger a question: the `NDA triage positions` section is missing, or it does not address a term that appears in the NDA being reviewed. The skill's examples of such terms are residuals clauses, the survival period, and one-way NDAs where the company is the receiver. For residuals clauses, the prompt would read:

> Your playbook doesn't cover residuals clauses. What's your default position — when should this be GREEN, when YELLOW, when RED? I'll add it to `~/.claude/plugins/config/claude-for-legal/commercial-legal/CLAUDE.md` so the next review is consistent.

*Is the answer used only once?*
No. Claude records it in that config file, where later reviews will find it, and then carries on with the current triage under the new position.